When Claude Haiku 4.5 runs a long agent task, it tracks the space left in its context window and manages its work against that space. The ability is called context awareness, and the only other model with it is Claude Sonnet 4.5, now retired on Anthropic-operated platforms. For handling the transition from a filling context window to a fresh one, the Claude Platform feature that complements this ability well is the memory tool.